Covering all workspaces at once with audit records of Anthropic staff access takes a request to the Anthropic account representative and an eligibility review, after which Anthropic enables the capability at the organization level. Holders of Enterprise Data Controls or Enterprise Frontier Safeguards need not ask: certain steps in a workspace switch it on for that workspace on Claude Models on Google Cloud (Anthropic managed), Claude Platform on AWS and Claude Platform. Either route enables Access Transparency.